**Debugging a run of Anthropic's orchestration mode example, I keep seeing strings like "(no output)" and "(exit code 1)" in bash results. Which ones count as errors?**

Those notes come from `run_bash`, the Python function in this Claude API example that executes bash tool commands locally. It returns a tuple, `(output, is_error)`:

- **Timeout:** the output is "command timed out after 60s" and `is_error` is True.
- **Nonzero exit:** the output is prefixed with "(exit code N)" and `is_error` is True.
- **Nothing printed:** the output becomes "(no output)".
- **Too long:** the text is cut and ends with "(truncated at 8000 chars)".

The last two don't set the flag themselves. For a command that finishes, `is_error` is `proc.returncode != 0`, so a silent success is not an error. The function has no sandbox and is example code only.